Ravi is working in VS Code while Claude Code has several sub-agents busy on a migration. He wants to see how many are running, read what one of them has done, and halt another that has gone in a direction he does not want.

The Claude Code VS Code extension gained an agent map in version 2.1.269. A pill in the footer labeled "N agents" opens a map of the session's sub-agents. The map has a card for each agent, a Stop agent action, and transcripts that are read-only. Ravi opens the pill, reads the transcript he is curious about, and uses Stop agent on the one he wants to end.

If he works in Focus view, the same release added live progress rows for running subagents, placed under the tool-call groups.